**`session.status_idled` as the production human-in-the-loop signal**

`session.status_idled` is the Claude Managed Agents webhook event that drives human-in-the-loop work, meaning work where a person reviews something before the agent continues, in production. Your server is notified when the session goes idle, and the session stays idle until the server responds, with no long-lived connection on your side. It replaces the streaming pattern, which is convenient during development because everything happens in one process, but which holds an HTTP connection open throughout the review, doesn't scale and doesn't survive process restarts.